Sofia is building her own Model Context Protocol (MCP) client for a travel-booking app. A partner's server turns down her requests with the code `-32022`, and she is about to email the partner to ask which protocol versions it speaks.

She can find out without asking. Code `-32022` is an `UnsupportedProtocolVersionError`, and its `data` field lists the versions the server supports, so the answer is already in the error she received. She can also call `server/discover` on the server, which shows the protocol versions it supports. Either list can be compared with the version her client declares in each request's `_meta` under `io.modelcontextprotocol/protocolVersion`. This check of protocol compatibility is one of the standard steps when an MCP server fails to connect.